**Code review nit: I wrote `identity_token_provider=fetch_google_identity_token()` with parentheses in my Cloud Function. Right or wrong?**

Drop the parentheses. The Anthropic Python SDK pattern for Workload Identity Federation on Google Cloud passes the no-argument function itself, so that the SDK can call it again for a fresh Google identity token:

```python
import os
import anthropic
import google.auth.transport.requests
import google.oauth2.id_token
from anthropic import WorkloadIdentityCredentials

AUDIENCE = "https://api.anthropic.com"


def fetch_google_identity_token() -> str:
    request = google.auth.transport.requests.Request()
    return google.oauth2.id_token.fetch_id_token(request, AUDIENCE)


client = anthropic.Anthropic(
    credentials=WorkloadIdentityCredentials(
        identity_token_provider=fetch_google_identity_token,
        federation_rule_id=os.environ["ANTHROPIC_FEDERATION_RULE_ID"],
        organization_id=os.environ["ANTHROPIC_ORGANIZATION_ID"],
        service_account_id=os.environ["ANTHROPIC_SERVICE_ACCOUNT_ID"],
        workspace_id=os.environ.get("ANTHROPIC_WORKSPACE_ID"),
    ),
)
```

The rule, organization and service account IDs are read with `os.environ[...]`, while the workspace ID uses `os.environ.get(...)`. The resulting client calls the Claude API as usual, for example through `client.messages.create`.